`config` is the argument of `client.beta.environments.create` that describes an environment in Claude Managed Agents (beta). The Python example below sets its `type` to `cloud` and its `networking` to `limited`, with `allow_package_managers` turned on. You create an environment once, as you do the agent, and reuse both across sessions by passing `environment.id` as `environment_id` whenever a session is created.

```python
environment = client.beta.environments.create(
    name="weather-env",
    config={
        "type": "cloud",
        "networking": {"type": "limited", "allow_package_managers": True},
    },
)
```